Rafael teaches a workshop on Model Context Protocol (MCP) servers and wants to show, from a terminal, which prompts his demo server offers and how one looks when filled in. He also plans to turn up the server's logging midway.

The MCP Inspector CLI handles the prompts with two methods. `prompts/list` needs no companion flags. `prompts/get` requires `--prompt-name` and takes optional `--prompt-args` as `key=value`:

```bash
mcp-inspector --cli node build/index.js --method prompts/list
mcp-inspector --cli node build/index.js --method prompts/get --prompt-name <name> --prompt-args price=1.50
```

The logging demo has a condition. `logging/setLevel` requires `--log-level` and works in the legacy protocol era only, because modern servers opt in per request instead. Rafael includes that step only if his demo server runs in the legacy era.